Aisha administers Claude for a consultancy. The research channel in Slack does heavy analysis, and people there begin each thread by asking Claude to change models. She wants conversations to begin on the right model without that step.

The Claude Tag **Model** setting does this. It chooses the model that new channel sessions in a scope start on, where a scope is a channel, a workspace, or the whole organization.

Its location depends on the scope. For the whole organization, it is the **Model** row on the main `claude.ai/admin-settings/claude-tag` page. For a workspace or a channel, Aisha goes to the **Channels** tab under **Claude's access**, opens that scope's page, and finds the setting on its **General** tab. Because only the research channel needs the change, she sets it on that channel's page.